A reviewer left questions on a pull request that Jonas opened last week with help from Claude Code. He has dozens of past sessions and cannot remember which conversation produced that change.

Since Claude Code 2.1.122, the pull request's own link is enough to locate it. The `/resume` command has a search box, and pasting a PR URL into that box finds the session that created that PR. Jonas types `/resume`, pastes the URL from his browser, and gets the matching session.

The lookup works for four hosting services: GitHub, GitHub Enterprise, GitLab and Bitbucket. A colleague whose repository sits on GitLab or Bitbucket can therefore search the same way Jonas does on GitHub.